`--startup-timeout-min <n>` is a flag of the Claude Code self-hosted runner, the process that executes cloud sessions on your own hosts. Self-hosted environments are in public beta on Team and Enterprise plans. The runner releases a session's slot when the session's child process hasn't initialized within `<n>` minutes after cloning. The default is `15`, and `0` disables the timeout. One case is counted differently: during a turn that begins before the child initializes, the session holds its slot until `<n>` minutes pass with no line on the child's activity channel.

```bash
claude self-hosted-runner --startup-timeout-min 20
```